**The agent called my custom lookup tool twice in one Claude Managed Agents session. When I reply from Java, how do I say which call each answer belongs to?**

Through `customToolUseId` on `BetaManagedAgentsUserCustomToolResultEventParams`. Its value must be the id of the `agent.custom_tool_use` event that you are answering, an id that looks like `sevt_abc123`. Keep the id of each such event and put it on the matching result:

```java
BetaManagedAgentsUserCustomToolResultEventParams.builder()
    .customToolUseId("sevt_abc123") // id of the agent.custom_tool_use event
    .addTextContent("Order found.")
    .build();
```

Add the result to `EventSendParams` with `addEvent` and send it using `client.beta().sessions().events().send`. Check each event's `evaluated_permission` beforehand: confirm an `ask` before running the tool, and leave a `deny` unrun and unanswered.